**No "Cowork" option in the message box?**

When the message box lacks the "Chat" and "Cowork" choices, you are on the new Claude experience, where any conversation can take on a task and nothing has to be selected first. Where the two options do appear, pick "Cowork" before typing. Either way, you open Claude on the web at claude.ai, in the desktop app, or in the mobile app, explain what you want done, look over the approach Claude proposes, and let it proceed. That is how a Claude Cowork session gets started.